**Isn't a hand-set thinking budget more precise, and so better?**

*I've always believed that choosing the token allowance myself must beat leaving it to the model. Convince me otherwise.*

Anthropic's evaluations point the other way: adaptive thinking reliably performs better. The two Claude API modes differ in who makes the call:

- **Extended thinking:** you set the thinking budget by hand with `thinking: {type: "enabled", budget_tokens: N}`.
- **Adaptive thinking:** you send `thinking: {type: "adaptive"}`, and Claude determines when and how much to think.

Availability depends on the model. Adaptive thinking is supported on Claude 4.6 and later models and Claude Mythos Preview. Claude 4.7 and later models reject `budget_tokens` with a 400 error, while Claude 4.5 and earlier models support only extended thinking. For a hard ceiling on output, set `max_tokens`, which caps thinking and response text combined.